A logistics startup runs a weekly job in which an AI assistant summarizes shipment delays. After a colleague rewrote the prompt, the summaries got worse. The developer wants the job back on the earlier, known-good setup while the new prompt is debugged.

Claude Managed Agents keeps every changed configuration of an agent as an immutable version, numbered with an integer. A session, which is one interaction with the agent, can be pinned to a version by passing an object as `agent` instead of a string. In the Python SDK:

```python
session = client.beta.sessions.create(
    agent={"type": "agent", "id": agent.id, "version": agent.version},
    environment_id=environment_id,
)
```

Both `agents.create()` and `agents.update()` return `version`, so the developer stores it alongside the agent ID and supplies the number of the good version. A bare string ID would select the latest version, which here is the one with the regressed prompt.